**The agentic loop in Claude Code**

The agentic loop is the cycle that Claude Code, Anthropic's terminal-based coding agent, runs to handle a request. It begins when the user enters a prompt. Claude then gathers the context it needs, takes action such as editing a file or running a command, and verifies the results to determine whether they achieve what the prompt set out to do. The three working stages are gather context, take action and verify results.